A Python developer writing a log-analysis agent has a shell wrapper whose read call blocks until a command finishes. He needs it to give up on stuck commands without leaving stray processes.

For Claude's bash tool (`bash_20250124`), where the application runs the commands Claude requests, one pattern moves the blocking call into a worker thread and waits with a deadline:

```python
import concurrent.futures
import os
import signal


def execute_with_timeout(session, command, timeout=30):
    with concurrent.futures.ThreadPoolExecutor(max_workers=1) as pool:
        future = pool.submit(session.execute_command, command)
        try:
            return future.result(timeout=timeout)
        except concurrent.futures.TimeoutError:
            os.killpg(session.process.pid, signal.SIGKILL)
            session.restart()
            return f"Error: command did not finish within {timeout} seconds"
```

Here `session` is the application's own object: `process` is a long-lived bash process, `execute_command` runs a command in it, and `restart` replaces it. The shell is started with `start_new_session=True`, which gives it its own process group, so `os.killpg` kills the shell and every process the command started. The example default is 30 seconds. Send the returned timeout message to Claude as a `tool_result` with `is_error` set to `true`.